Anthropic's client SDKs include a beta feature called the tool runner. Its job is the agentic loop, meaning the repeated cycle in which Claude calls a tool, the tool runs, and the result goes back to Claude. Alongside that loop, the tool runner takes care of error wrapping and type safety. A developer defines tools with the SDK helpers and passes them to the runner, and no longer has to process tool calls, tool results, or conversation management by hand.